**Test time compute and dynamic workflows**

Boris Cherny, the creator of Claude Code at Anthropic, laid out a mental model of test time compute while hosting Ramp's engineers on his interview series, Office Hours. In his description it runs along a scale: low, medium, high, extra high and max. Each setting is a ceiling, or in his words, "This is the maximum amount of thinking the model can use." The model will not always use that much.

Cherny places dynamic workflows at the next level of this scale and calls them a new form of test time compute. In a dynamic workflow, Claude orchestrates a bunch of subagents. They may execute in parallel or serially, and further rounds of adversarial verification may be added according to what the task seems to need. A user starts one by telling Claude to "use a workflow."

He introduced the technique while discussing the model Fable. Cherny keeps a set of tests that he runs on each model at release. He said no model before Fable had been able to complete the whole set, and Fable was the first to do everything. On occasions when Fable struggled, he turned to a dynamic workflow.

Ramp Staff Software Engineer Austin Ray asked how these workflows compare with loops for long-horizon goals. Cherny answered that the kind of work decides it. Loops suit repetitive work; he has one that babysits his pull requests, fixes the CI and rebases them automatically. Dynamic workflows suit dynamic work, where the steps are not known ahead of time. System optimization was his example, since the next optimization is not necessarily known in advance.